**The encryption key is turned away**

A platform engineer named Adaeze wants a new Workspace's stored data encrypted with her company's own key. She passes the key configuration's ID when creating the Workspace, and the call is rejected.

She is using `external_key_id` on the Claude API's Create Workspace endpoint, `POST /v1/organizations/workspaces`. That field names a customer-managed encryption key (CMEK) configuration and requires CMEK to be enabled for the organization. Her response has HTTP status 400 and the value `external_key_validation_failed` in `error.details.error_code`. The External Key failed Anthropic's validation, so the request was refused.

Adaeze reads the error's message, which gives the reason if there is one. On Claude Platform on AWS, the key is validated against the Workspace when it is attached, so a key-policy problem is reported as an error on this request.